During code review for a fitness-coaching app, a reviewer blocks a pull request because it adds `configs/production.json`, a file full of Anthropic IDs. The author had been pasting the file onto servers by hand and wanted it versioned.

The commit is fine. On Claude Platform, a profile is a named configuration that the Claude SDK and the `ant` CLI read, and its config file at `<config_dir>/configs/<profile>.json` is non-secret. It can be committed or built into a container image. The file holds five things: `version`, the `authentication` block, `organization_id`, `workspace_id`, and `base_url`. For Workload Identity Federation, the `authentication` block can name the federation rule and the path where the identity provider's token is found.

The file a reviewer should reject is its sibling, `<config_dir>/credentials/<profile>.json`, which contains the cached `access_token` and is secret.